**Q: I haven't connected any search tools. I figure the ip-legal `/clearance` skill just has Claude list conflicting marks from memory as the search results?**

It forbids that. With no search connector, the skill in Anthropic's claude-for-legal repository tells Claude not to present results inferred from model knowledge as search findings. Claude must write a fixed statement beginning "No database search was run." It says the triage did not hit TESS, Solve Intelligence, Descrybe, CourtListener, state registries, Madrid/WIPO, or any common law or unregistered-mark sources, and that a knockout or full search across those databases is required before any conclusion about availability. The triage then continues with intrinsic-bar analysis and structured confusion factors, limited to marks you identified or that came up in the conversation.